An editor on a research publishing desk must plan layout and asks how many visuals to expect in a quarterly results update, and of what kind. The earnings command in the equity-research plugin of Anthropic's repository anthropics/financial-services calls for 8-12 charts. It lists the subjects: quarterly revenue progression, quarterly progression of earnings per share (EPS), margin trends, revenue by segment, a beat/miss summary showing results against consensus, estimate revisions, and valuation charts. The charts belong inside the report, and the pre-delivery checklist includes the line "All charts embedded (8-12 total)". The same checklist requires a source citation on every figure and table, so the editor should expect a citation with each chart.